Claude Code running inside a local Cowork session in Claude Desktop never fetches settings from the admin console, yet it still receives the organization's telemetry collector. The desktop app supplies that collector through `OTEL_*` environment variables. Its value comes from the Cowork OpenTelemetry form, located under **Monitoring** in the admin console's Data and privacy settings. Sessions in the Code tab are outside that form's reach, since it covers Cowork only.